A theater's lighting-cue assistant has a "rehearsal lock" button. While it is on, the model may inspect cues but not modify them. The app implements this by sending a shorter `tools` array and a stricter system prompt on the next request.

With Claude Mythos 5.1, that approach breaks preserved thinking. The Claude API records the system prompt and tool set in each `thinking` block's `signature`, so replacing either in place loses the reasoning after the change (`drop_block`) or fails the request (`error`).

Entering a mode such as plan or read-only should add to the conversation instead. The app withdraws the editing tools with `tool_removal` when the lock goes on and re-offers them with `tool_addition` when it comes off. The lock's instructions go out as an appended message. The top-level `system` prompt and `tools` array stay exactly as first sent.